Every request has to bring its own middleware on one of the Ruby SDK's Claude clients. Take a lambda that returns the key to `x-api-key` for a proxy, now that the SDK for API version `2026-10-21` sends it as a bearer token:

```ruby
send_x_api_key = lambda do |req, nxt|
  next nxt.call(req) unless req.headers["authorization"] == "Bearer #{api_key}"
  nxt.call(req.with(headers: {**req.headers.except("authorization"), "x-api-key" => api_key}))
end
```

Supplying it as `request_options: {middleware: send_x_api_key}` on each call is required for `Anthropic::AWSClient`, which takes no `middleware:` argument.